Callum, an operations manager on a claude.ai Enterprise plan, moved his vendor-review project into Claude Desktop on third-party (3P). The central conversation and its side discussions all showed up as chats, but the recurring weekly job, the files, the instructions, and the remembered notes did not.

Those gaps are expected for a claude.ai project that has a main chat and threads, which Claude Desktop 20.24353.0 or later imports as an ordinary project. The import never brings such a project's files or scheduled tasks. Its memory comes only when **Bring Claude’s memory too** is selected in the **Review** step, and notes that can't be matched to one project are left out.

In Callum's case the checkbox wouldn't have helped: an export from a Team or Enterprise plan has neither the project's instructions nor its memory. He has to save what he needs from claude.ai himself.